**Q: Which Zoom Phone endpoint handles a user's shared access settings?**

They are managed at `/phone/users/{userId}/settings/{settingType}`, where `{userId}` identifies the user and `{settingType}` the kind of setting. The Zoom Phone API reference in the partner-built Zoom plugin of anthropics/knowledge-work-plugins lists three methods there. `POST` adds a user's shared access setting (operation ID `addUserSetting`), `PATCH` updates one (`updateUserSetting`) and `DELETE` deletes one (`deleteUserSetting`). No `GET` is listed on this path. Watch the similar names: `updateUserSetting`, singular, changes a shared access setting, while `updateUserSettings`, plural, is `PATCH /phone/users/{userId}/settings` and updates the user's profile settings.